`client.beta.organization.spend_limits.set` is the Python SDK beta method that sets a per-user spend limit override through the Spend Limits API, available to Claude Enterprise organizations only. It takes a `scope` naming the user and an `amount`. The amount is a string in minor units of the organization's billing currency, so `"75000"` is $750.00 when billing is in USD. The call requires an Enterprise Admin API key with `write:spend_limits`.

```python
client = anthropic.Anthropic()

spend_limit = client.beta.organization.spend_limits.set(
    scope={"type": "user", "user_id": "user_01AbCdEfGh"}, amount="75000"
)

print(f"id: {spend_limit.id}")
print(f"amount: {spend_limit.amount}")
```